**IP allowlist coverage of the Console and the Claude API**

For Claude Platform organizations, the beta IP allowlist limits access to trusted IP ranges in the Claude Console UI and on these Claude API endpoints:

- Messages
- Message Batches
- Token counting
- Models
- Files
- Skills

Coverage holds for both kinds of credential: an API key or a Workload Identity Federation token, the short-lived token that can be used instead of a key.